The Swagger Contract Testing plugin in the Claude marketplace includes seven skills. In alphabetical order they are asyncapi-generator, asyncapi-parser, drift-testing, oas-generator, openapi-parser, pact-coverage and pactflow. Between them they generate API specs from code, parse specs into Drift test cases, verify API implementations with the Drift CLI, check the coverage of Pact consumer tests, and assist with PactFlow and Pact contract testing.